A customer support director at a legal services company is asked what could go wrong with a new reply-drafting assistant. He writes "AI hallucination" and wonders why counsel sends it back.

Anthropic's aia-generation skill, which drafts AI impact assessments in the ai-governance-legal plugin of the claude-for-legal repository, uses that exact phrase as an example of a bad risk entry. Its reason is that the phrase "Applies to every LLM; says nothing." An LLM is a large language model, and since all of them share the problem, the label reveals nothing about this deployment.

The skill's illustrative rewrite reads: "Model may generate plausible but incorrect legal citations — support agents have no current verification step before sending to customers." That version names the kind of error and the missing check in the workflow, which ties the risk to the design.